Moving middle-school readers from literal comprehension to analysis is the job of a whole-class discussion that grows out of Think-Write-Pair-Share and ends with a debrief on the quality of the discussion as well as its content. Eighth graders or strong groups use a fishbowl or Socratic Seminar format. Earlier in the lesson, students mark up the text through an assigned lens (claim development, craft moves, or evidence for the central idea) and compare their annotations in pairs. These are the Structured Discussion and Close Reading phases for grades 6–8 ELA in Anthropic's `k12-lesson-plan-creation` skill.